A hobbyist built a small Model Context Protocol (MCP) server that organizes recipes. She wants it to summarize long recipe text, but she does not want to buy and store a model key inside the server. She has heard that a server can borrow the model of the app connected to it.

That mechanism is MCP Sampling: a standardized way for a server to request LLM "completions" or "generations" from a language model through the client. The server needs no API key of its own, and the client keeps control over model access, model selection and permissions.

The catch is timing. Sampling is deprecated as of MCP protocol version `2026-07-28`, and new implementations SHOULD NOT adopt it. For a new recipe server, the recommended path is to integrate directly with an LLM provider's API.